Before a small business owner says yes to a payroll run, they need a document to look over. In Anthropic's Small Business plugin, published in the anthropics/knowledge-work-plugins repository on GitHub, that document is called the run sheet. Its contents, from the per-person blocks and totals to the closing approval question, are set out in the Run Sheet Format reference that belongs to the plugin's payroll-prep skill.